**Which CRMs each part of Zapier for Sales names**

The Zapier for Sales plugin on the Claude marketplace works leads and deals through Zapier in seven CRMs (customer relationship management systems): Follow Up Boss, Pipedrive, Salesforce, HubSpot, Close, Zoho CRM and LeadConnector. The descriptions of individual components name shorter lists. This table compares three of them.

| CRM | `lead-lookup` | `sales-setup` | `new-lead-follow-up` (follow-up tasks) |
|---|---|---|---|
| Follow Up Boss | named | named | named |
| HubSpot | named | named | named |
| Pipedrive | named | named | named |
| Salesforce | named | named | not named |
| Close | named | named | not named |
| LeadConnector | named | not named | not named |
| Zoho CRM | not named | not named | not named |

The widest of the three lists belongs to `lead-lookup`. In its six CRMs it finds contacts, leads and deals through Zapier, adds notes and tasks, and answers pipeline questions.

Five CRMs appear for `sales-setup`, which gets a sales rep or team started on Zapier. It connects the CRM, the phone and the calendar, and afterward shows today's leads or bookings.

For `new-lead-follow-up`, three CRMs are named as places where it creates follow-up tasks through Zapier. Its outreach is described separately: new leads are texted or emailed within minutes through Quo, Twilio, RingCentral or the CRM, and this can happen once or for every new lead.

Follow Up Boss, HubSpot and Pipedrive are the CRMs that all three descriptions share.